On a freshly set-up laptop, an operations manager hands Claude an Excel workbook of wallet names to load into TRES Finance. The import halts before any row is read, with a message about a missing library.

This is the intended path in `tres-import-contacts`, a skill of the TRES Finance plugin for Claude Code. For XLSX files it tells Claude to use Python with the library `openpyxl==3.1.5`. When the library is absent, Claude is to stop and display a message that begins "openpyxl is not installed. Please run:" followed by this command:

```
python3 -m venv .venv && .venv/bin/pip install openpyxl==3.1.5
```

The manager is the one asked to run it. The requirement applies to XLSX files; for CSV files the skill uses Python's built-in `csv` module instead.